Consider an assistant on Amazon Bedrock (`bedrock-runtime`) that reads PDFs today and will later add system instructions partway through chats and summarize long histories. Reading PDFs with Claude places no constraint on the API, since Converse and InvokeModel both accept them. The two planned additions do: mid-conversation system messages and compaction on demand (beta) run only on certain models, and Converse is not the route to either one. The API that serves all three needs is InvokeModel.